Claude Duet (research preview) is a proactive agent that messages you with briefs, task updates, and things it noticed in your connected apps. You can tell it what you want to hear about and how often. To hear less, you might write, "Leave newsletters out of my updates. I only want to hear about email that needs a reply from me." To hear more, you might write, "Whenever a date changes, tell me, and also tell me what else it affects."